Conversational intelligence and research is the AI capability that Anthropic's "The founder's playbook: Building an AI-native startup" frames as an "on-call expert for every domain." It addresses first-year questions a founder almost certainly can't answer going in: how to structure a cap table, what a defensible product roadmap looks like, and what belongs in an enterprise software contract. The old answer was to find someone who knows. For a bootstrapped or pre-seed founder, the playbook says, that could mean time spent gathering knowledge instead of building, or a chunk of early capital burned on a consultant.